"Just make it quicker," wrote the owner of a florist's website to the contractor who maintains its greeting-card message writer, which calls the Claude API. Money never came up, and some of the promising options would raise the bill.

In Claude API latency optimization, an unset cost limit defaults to no extra cost: total cost per task stays at or below today's. The contractor states that assumption and carries on. Paid levers such as fast mode or a longer cache duration are not dropped from the report when they exceed it. Each is described with its price and labeled "above your cost limit", and the label says that this limit is the default and not one the owner chose. She can then see what spending more would involve. Relaxing the limit is her decision, and the contractor does not make it for her.